**REVIEW.md in anthropic-sdk-php**

`REVIEW.md` is the file of code review instructions in the GitHub repository anthropics/anthropic-sdk-php, home of the Anthropic SDK for PHP. It lists issues that reviewers report as "Important" alongside functional bugs, and it lists issues they should not report. A code generator writes most of the file. Rules for reviewing the repository's hand-written code go under the heading "This repository's own rules", and a change anywhere else in the file belongs in the generator.